**I've got an agent created through the Anthropic Java SDK. When I build the Managed Agents session, is the ID string the only thing it accepts for the agent?**

Two forms are available. The short one passes the ID directly with `.agent(agent.id())`, where `agent` is the object returned by `client.beta().agents().create(...)`. If the agent was created earlier in setup, you pass the ID you stored at that time.

The other form is typed: you construct the reference with `BetaManagedAgentsAgentParams.builder()`, set its values, finish with `.build()`, and give that to the session. That class is imported from `com.anthropic.models.beta.sessions`. Whichever you choose, the session is created with the beta call `client.beta().sessions().create`, and the agent must already exist.